**Apply (all models)** and **Apply** for the current model only are two answers to Claude Code's one-time prompt titled "Autocompact now defaults to 400k tokens", which asks which of your native 1M models use the `auto` window at 400K. The first moves all of them to `auto` and discards the sizes you had saved for them. The second moves just the current model to `auto`; your other native 1M models keep their saved size, or get 1M saved if they were on `auto`.